# Finding the agent loop and the entrypoint in the macOS computer-use quickstart

To study how the claude-quickstarts computer-use-best-practices agent handles streaming sampling, retries, the experimental advisor tool (guidance from a more capable model) and compaction (server-side summarization of the conversation), the file to open is `computer_use/loop.py`. Questions about how the program starts from the command line lead to a different file. The CLI entrypoint, along with `build_tools()` and `build_system_prompt()`, is in `computer_use/__main__.py`.